A plant manager at a site called Fairview is tired of receiving a fresh summary page each morning and saving it over yesterday's copy. She wants one page to return to. The Claude for Manufacturing plugin, a reference implementation in Anthropic's `claude-plugins-official` GitHub repository, is designed to provide that. It keeps two live dashboards per site, one for Operations and one for Quality. Both are published to the Claude artifact store, which belongs to the user's Claude account. Every later run updates them in place instead of handing over a page for the user to save over the last one. For her site, the two pages are titled `Fairview: Operations Command Center` and `Fairview: Quality Register`. The shared rules for both are in the plugin's `shared/live-dashboard.md` file.